**Q: After a Managed Agents session with custom tools finishes, is the transcript gone? And how does ZDR apply?**

The transcript remains. In Claude Managed Agents (beta), sessions are stateful resources, and their transcripts persist until you delete them. Removing one takes an action on your side.

As for zero data retention (ZDR), Claude Managed Agents is not eligible, and that includes custom tools served from self-hosted sandboxes, where your worker runs the tool code inside your own sandbox. There is a single exception: self-hosted Managed Agents under Legacy ZDR. Outside that case, running the tools in a sandbox you host does not make the feature ZDR eligible.